Immersive mode, a feature of the Zoom Apps SDK Layers API, takes over the entire meeting video area. Once it is running, the app decides where each participant's video appears, can add background images and can overlay web content. The immersive-mode guide in the Zoom plugin (in Anthropic's knowledge-work-plugins repository) names five use cases: a podcast layout, a talk show, a classroom, a game show and branded meetings.